A training coordinator at an engineering consultancy has ten minutes at an all-hands meeting to explain a new app with three tabs. Staff keep asking her which one they should open.

The app is Claude Desktop, and Anthropic's June 22, 2026 announcement for AWS, Google Cloud, and Microsoft Foundry customers sorts its three surfaces by purpose. Chat is for quick answers and thinking through a problem. Claude Cowork is for work people would rather hand off. Claude Code is for engineers who want agentic coding without living in a terminal.

She can turn that into a rule of thumb. A project manager weighing two schedules opens chat, an analyst who wants a report produced opens Claude Cowork, and a developer who prefers to stay out of the command line opens Claude Code. One deployment covers all of these roles.